How long should a script keep waiting? A podcast network's developer polls for the scan result of a show-notes plugin, the answer stays "unavailable", and the script has no rule for giving up.

When a version's content scan in Claude Platform's Plugins API keeps reading `scan_unavailable`, the stopping point is yours to choose, for example 1 hour. What happens at that limit depends on the plugin's history. If no version of the plugin has ever had a `pass` or `warn` scan, get a new scan then. For an organization-owned plugin in a `manual` marketplace, that can mean uploading the same files as a new version, and claude.ai may also offer a retry. If some version has had a `pass` or `warn` scan, try again later.

Requests sending the `ce-plugins-2026-09-01` beta receive this `reason` with hyphens in place of underscores.